**Questions and answers: the final stretch of Claude Code 101**

*How is the course divided?*
Claude Code 101, hosted on Claude Academy, groups its lessons on Claude Code under four headings. They are "What is Claude Code?", "Your first prompt", "Daily workflows" and "Customizing Claude Code".

*Which of the four parts comes last?*
"Customizing Claude Code" is the final group of lessons before the quiz.

*What does that part teach?*
It has a lesson on each of five subjects: the CLAUDE.md file, subagents, Skills, MCP and hooks. The CLAUDE.md lesson leads the part and the hooks lesson closes it.

*I want to learn about MCP or Skills in Claude Code. Does the course cover them?*
Yes. Each has its own lesson inside "Customizing Claude Code". "Skills" comes after "Subagents", and "MCP" comes after "Skills".

*What follows the Hooks lesson?*
The course quiz does. On the quiz page, "Hooks" is shown as the previous lesson.

*How many quizzes are there?*
There is one. Claude Academy marks it "Quiz 1 of 1", so the four parts do not each end in a separate quiz.

*How much time should I set aside for it?*
The quiz is listed at 3 minutes.

*Is anything left after the quiz?*
A completion badge is next in the sequence, and it is the last item in the Claude Code 101 outline.